**I'm setting up Anthropic's long-horizon coding agent demo on my work laptop, and something keeps rejecting my pushes to the GitHub repo. How else can I get the workflow files up there?**

The deployment learnings (LEARNINGS.md) in `anthropics/riv2025-long-horizon-coding-agent-demo` cover this case. Some corporate environments run git hooks, such as a code-scanner hook, that prevent `git push` to repositories that are not on an allowlist. The documented workaround is to upload the workflow files directly through the GitHub Contents API:

```bash
gh api repos/<GH_OWNER>/<GH_REPO>/contents/<PATH> \
  -X PUT \
  -f message="chore: add file" \
  -f content="$(base64 -i <LOCAL_FILE>)"
```

Replace `<GH_OWNER>/<GH_REPO>` with your target GitHub repository, `<PATH>` with the destination path and `<LOCAL_FILE>` with the file to upload. The command sends the file's base64-encoded contents along with a commit message.